**A tiny file began and finished downloading within a single click. I logged both events and the API refused. What did I break?**

One `browser_state` block can't hold two state changes for the same `download_id`. With the browser use tool (`browser_toolset_20260801`), a download that starts and ends during one call reports only `download_completed`. Check the fields as well: each entry may carry only what its `type` declares, so `size_bytes` on a `download_started` entry is rejected.

The opposite case has a rule too. When there is no change to report, omit `state_changes`, or omit the whole block on results where it is optional. An empty `state_changes` array is invalid. Successful `new_tab`, `switch_tab`, `close_tab` and `list_tabs` results still need their block. The Claude API answers each violation with `invalid_request_error`.